An MCP server is a program that provides context to MCP clients, the components through which an AI application connects under the Model Context Protocol (MCP). The term describes the program that serves context data and says nothing about its location. MCP servers can execute locally, on the same machine as the application, or remotely.